Users need to see which account they are about to connect to Claude, so show them its verified email address on a form that other sites can't frame. That form carries the account's ID and a session-tied CSRF (cross-site request forgery) token. On submission, proceed only when the ID equals the account logged in to this browser's session, then save the session's account ID server-side alongside `state`, `nonce`, and the code verifier. A plain link won't do: adding Sign in with Claude (beta) to a logged-in account begins from a `POST` form.